`client_id`, `client_assertion_type` and `client_assertion` are the body parameters for assertion-based client authentication in Claude Platform OAuth (beta). They go in every `POST` to the pushed authorization request (PAR), token and revocation endpoints. The `client_id` is the OAuth app's client ID and stays mandatory even though an assertion is present. The `client_assertion` is a JWT from the developer's identity provider, and its type is a fixed URN.

```json
{
  "client_id": "<your client ID>",
  "client_assertion_type": "urn:ietf:params:oauth:client-assertion-type:jwt-bearer",
  "client_assertion": "<JWT from your identity provider>"
}
```